**Isn't an inline visual in Claude just an artifact?**

*I've used Claude for a long time and assumed any diagram it makes is an artifact. Is the visual that shows up mid-answer the same thing?*

No. An inline visual, which is a diagram, chart or interactive piece that Claude builds as part of a chat answer, is not a full artifact. The diagram streams in at the spot where the text of the answer would have been, and the conversation keeps going from there, so you can ask your next question right away. The two are connected in one way: if you hover over the visual and choose Save as Artifact, you keep the interactive version past the conversation.